Not every request that reaches a tunneled Model Context Protocol (MCP) server in Claude Enterprise necessarily started at Anthropic, which is why each server must authenticate whoever calls it. The MCP tunnel's TLS session gives no proof of origin, and a system lying between Anthropic and your proxy can inject requests or drop traffic. Callers on the internet are stopped, though, by Anthropic's restriction on tunnel access.